With `tls.crt` and `tls.key` issued and checked, one job remains under the "Your own server certificate" option of a Claude Enterprise MCP tunnel on Kubernetes: the proxy (`mcp-proxy`) has to receive them. Run this where the two files are stored, with the install name (`mcp-tunnel` here) as the namespace:

```bash
kubectl -n mcp-tunnel create secret generic tunnel-tls \
  --from-file=tls.crt --from-file=tls.key
```

In the Helm chart's `values.yaml`, swap the current `certificates` block for the following one, whose `serverCertSecret` key carries the Secret's name:

```yaml
certificates:
  serverCertSecret: tunnel-tls
```